`input_schema` describes the arguments of a Claude Managed Agents custom tool in JSON Schema. It accompanies `"type": "custom"`, a `name` and a `description` in the tool's declaration, which goes into the agent's `tools` list. The Python example declares `run_tests`, an object input with one required string property, `test_path`:

```python
{
    "type": "custom",
    "name": "run_tests",
    "description": "Run the test suite",
    "input_schema": {
        "type": "object",
        "properties": {
            "test_path": {"type": "string", "description": "Path to test file"}
        },
        "required": ["test_path"],
    },
    "permission_policy": {"type": "auto"},
}
```